The three declared boundaries of preserved thinking on the Claude API are a new conversation, a user-invoked reset, and a request after compaction that sends no thinking blocks. Only there may a harness re-render `system` and `tools`. Switching models is absent from the list: a re-render that lasts into later requests on the model that minted the `thinking` blocks fails the prefix check. A fixed prompt for each model can fail as well, whenever one model that runs the check reads blocks from another that runs it.